**Organizing Poptin segments, properties and topics in Claude**

Audience organization in Poptin involves segments, contact properties and subscription topics, each of which may need to be created, previewed, updated or otherwise managed. Bulk contact import and campaign sending are separate jobs that fall outside this skill's intended use. In the Poptin plugin for Claude ("Email Marketing & Pop Ups - Poptin"), the skill meant for the organizing work, operating through Poptin MCP, is `manage-poptin-audiences`.